A request to Claude Sonnet 5.6, Claude Opus 5.6 or Claude Opus 5.5 that comes back as a 400 may be trying to switch off thinking or give it a token budget. Neither is allowed, and lowering the effort does not make disabling acceptable. These three models always think. In the Anthropic PHP SDK, the repair is to delete `thinking:` or to send its equivalent, `['type' => 'adaptive']`.

```php
// 400 at every effort level on these models
thinking: ['type' => 'disabled'],

// Accepted, and the same as leaving thinking: out
thinking: ['type' => 'adaptive'],
```